`client.webEventConsumer.event` is the call used for event subscription in `@zoom/rivet`, Zoom's Rivet JavaScript package. It takes two arguments, the name of the event first and the handler second:

```js
client.webEventConsumer.event(eventName, handler)
```

The Rivet Reference Map, a file in the rivet-sdk skill of the partner-built Zoom plugin for Claude, lists this pattern among the package's key API shapes.